Event planner Joaquín has spotted a plugin in Claude's directory that looks useful for a three-month conference project. He hesitates because he wants to be sure he can take it back out once the conference ends.

Both directions are short. In Claude or Claude Desktop, he goes to Customize > Plugins and opens the Discover tab, which shows the available plugins. He selects the plugin and clicks "Add." The plugin is then saved to his account, and its skills and commands become available in chat, in Cowork, and in Claude Code sessions signed in with the same Claude account.

When the project wraps up, Joaquín opens the plugin and selects "Remove," which takes it off his account.